**Q: I just installed Anthropic's productivity plugin and I'm a bit wary of running things blind. What should I expect the first command to do?**

The getting-started command is `/start`. In the productivity plugin from Anthropic's knowledge-work-plugins repository, it initializes tasks and memory and opens the dashboard. The README's example workflow shows the steps:

```
You: /start

Claude: [Creates TASKS.md, CLAUDE.md, memory/ directory, and dashboard.html]
        [Opens the dashboard in your browser]
        [Asks about your role, team, and current priorities to seed memory]
```

TASKS.md is the markdown task list, CLAUDE.md is working memory, memory/ is deep storage, and dashboard.html is the visual dashboard. Be ready to describe your role, your team and your current priorities, since in that example the answers seed the plugin's memory.